Setting `allowedWorkspaceFolders` in Claude Desktop on 3P (third-party) turns on Claude Code's sandbox for shell commands in Code sessions. This happens on macOS, and on Linux and WSL2 where the programs bubblewrap and socat work. Inside the sandbox most writes outside the listed folders are refused, but most reads are not. On other systems, Windows included, only Claude's file tools follow the list. Where Claude Code has its own managed settings, those usually win unless they set `parentSettingsBehavior: merge`.